Hana tests ported software, and a developer asks her whether he may reword an error message and tighten an argument check along the way.

The run1-toml difference report in Anthropic's code-migration-kit-with-claude-code addressed this in row 13, on the `dump()` guard of toml 0.10.2's `encoder.py`. Translation A, guided by the rulebook, kept the truthiness check `if (!f.write)` and Python's exact message, "You can only dump an object to a file descriptor". Translation B, the scratch baseline, used `typeof sink?.write !== 'function'` and a rewritten message, "dump() requires a sink with a write() method".

The verdict was "rulebook right", narrowly. The report reasoned that error messages are part of the observable parity surface, the behavior compared against the original. B's stricter guard also rejects a truthy non-callable `write` that Python accepts. As Amendment 8, the report asked to codify the exception mapping that A had improvised.